Calling the group and custom role endpoints of Anthropic's Admin API now takes one less header. Enterprise user management has left beta, and Anthropic's changelog says these endpoints no longer require the header tied to it. Developers can build on Enterprise user management as a stable API and send those requests without this header:

```
ce-user-management
```